Routing one conversation across two unlinked accounts costs reasoning on Claude Haiku 5.5 without causing an error. A thinking block that Claude Haiku 5.5 produced under the first account is discarded when the second account submits it, and the call completes normally. Blocks remain usable only in the producing account or one linked to it, matching how Claude Sonnet 5.5 behaves. The reason given for the drop, on the Claude API and Google Cloud Vertex AI when the beta header is sent, is `organization_binding_mismatch`.